Claude Code versions before v2.1.232 refreshed a marketplace late during a plugin install. A marketplace is the catalog a plugin is installed from. For a command such as `/plugin install <name>@<marketplace>`, those versions looked up the plugin first and refreshed the named marketplace only after that lookup missed. They also did so only when auto-update was turned on for that marketplace.